**Mapping routes for our internal gateway. Which Claude API paths cover uploaded files and custom skills, and with which methods?**

Two separate APIs handle those resources, and each has a `POST` and a `GET` endpoint:

```
POST /v1/files
GET  /v1/files
POST /v1/skills
GET  /v1/skills
```

The `/v1/files` routes are the Files API. It lets you upload and manage files so they can be used across multiple API calls. The `/v1/skills` routes are the Skills API, which is for creating and managing custom agent skills. Both are served from `https://api.anthropic.com`, and neither appears among the Claude API's beta APIs.